The inventory-planner skill in Anthropic's Small Business plugin tells Claude never to accept a vendor's substitution on the owner's behalf. A substitution is a vendor's offer of a different item in place of the one ordered. The skill's reasoning, given in its `po_drafting.md` reference file, is that "a different part number is a decision about what goes on a customer's job."